An instructional coach has seen machine-written handouts that run long, read above grade level, or disagree with the plan they accompany. She asks where a lesson-writing tool sets its quality bar before it produces anything.

For Anthropic's `k12-lesson-plan-creation` skill, included with Claude for Teachers, the answer is the first instruction of Step 5a, at the start of the output stage. Claude is told to read `references/output.md` in full before anything else in that step. The file holds the hard requirements for the content of every document the skill makes: brevity, everything matches, reading level and workload, sentence supports, and integrity. These apply to the lesson plan, the student-facing materials and the teacher observation template alike. The path is relative to the folder containing the skill's `SKILL.md`, so the coach can open that file to check the rules herself.